What should a test script save per question for a Claude-powered bicycle repair advisor? Its developer currently keeps a two-column CSV of question number and pass or fail, which explains little when a score drops.

The `/claude-api build-eval` layout defines a fuller row. `results.jsonl` holds one JSON object per case with these fields:

- `prompt_id`, and `prompt` containing the full text
- `tags`, an ordered list
- `stop_reason` and `status` (`ok`, or `truncated` when the response hit `max_tokens`)
- `grade`
- `model`, taken from the API response
- the side-channel metrics chosen for the eval, which are measurements kept beside the grade, such as `latency_s`

```json
{"prompt_id": "bike-07", "prompt": "Why does my chain skip under load?", "tags": ["drivetrain"], "stop_reason": "<from response>", "status": "ok", "grade": true, "model": "<from response>", "latency_s": 3.2}
```